**If I truncate `view` output, does Claude lose access to the rest of the file?**

*I've been returning whole memory files because I assumed that cutting them short would hide data for good.*

No, the rest stays reachable. With Claude's memory tool, `view` is the command that reads memory content, and your application's handler produces what it returns. For large files, consider capping how many characters `view` sends back, and let Claude page through the remainder with `view_range`. The file in your storage stays whole, and only the individual response is limited. This cap complements a limit on how large a memory file can grow, which your application is also responsible for enforcing.